**Fastest sanity checks for the Zoom plugin's `general` skill?**

The skill's 5-minute preflight runbook, part of the partner-built Zoom plugin for Claude in Anthropic's knowledge-work-plugins repository, lists three "quick probes":

- The routing matrix still points to existing `SKILL.md` files. `SKILL.md` is a skill's entrypoint, and `general` is the plugin's routing hub across Zoom products.
- Use-cases include at least one concrete implementation chain.
- The OAuth/scopes guidance matches the current Zoom Marketplace app model.

The runbook is meant to be used before deep debugging, and it lists https://marketplace.zoom.us/ among its official docs checkpoints.